Because the agent gets built live on the participant's own laptop, some setup is needed before the session starts. An Anthropic API key has to be at hand, and the workshop repository has to be cloned from cwc26.short.gy/workshops. Once it is cloned, running the following command moves into the repo for this particular session:

```
cd cwc-workshops/ship-your-first-managed-agent
```

These are the prerequisites for the Anthropic workshop "How to ship and scale agents with Claude Managed Agents."